Amara teaches a workshop on agents and wants her demo to show Git tools from a connected server at work. Her worry is that the agent could get the same answers by typing git commands into a shell, which would make the demonstration pointless. She has considered adding "please don't use the shell" to the prompt.

The Claude Agent SDK for Python has a setting for this: `disallowed_tools` in `ClaudeAgentOptions`. The Claude Cookbook example uses it to ensure that the agent works only through its MCP (Model Context Protocol) tools and not through Bash with git commands:

```python
options = ClaudeAgentOptions(
    model="claude-opus-5-5",
    mcp_servers=git_mcp,  # dictionary defining the Git MCP server
    allowed_tools=["mcp__git"],
    disallowed_tools=["Bash", "Agent", "WebSearch", "WebFetch"],
)
```

The list blocks the shell, the two web tools and `Agent`, which is the subagent tool. That tool was named `Task` before claude-agent-sdk 0.2.